A grid, a set of clues and answers on the last page make up the printable sheet that a user receives after asking Claude for a crossword through Pagespool's marketplace plugin. Whether the puzzle is about a topic, a word list or a person, the solutions come on the final page. The plugin that produces this sheet is Crossword Puzzle Maker.